**Q: My understanding is that the privacy-legal setup wants actual documents from me, not just answers to questions. Correct?**

Yes. In the opening of the `cold-start-interview` skill, from the privacy-legal plugin in Anthropic's claude-for-legal repository, Claude announces that it will ask to see three things: your privacy policy, your standard DPA (data processing agreement), and one PIA (privacy impact assessment) that you think is good. The skill's scripted reason is direct: "I'll learn more from those than from anything you tell me." The interview still asks questions, but these three seed documents are where the plugin reads your policy commitments, your DPA positions and your PIA structure.